The **Appearance** tab (name and homepage) and the **Settings** tab (redirect URIs) are where you edit a live Linked billing app in the Claude Platform OAuth beta. After editing, **Save changes** brings up a dialog box, and nothing has been saved at that point. If the dialog box displays **Prove your domain**, work through the named domains one at a time: add the DNS TXT record, click **Check**, and when it reads **Proven**, click **Next domain** or **Continue**. Finally, **Save and send** saves the change and sends it to Anthropic's review.